**Q: I'm new to Claude Code and just reported a glitch with `/bug`. What does Anthropic do with that report, and is it handled differently from `/feedback`?**

The `/bug` command reports through the same path as `/feedback`, and so does `/share`. Transcripts shared through any of these three Claude Code commands are retained for 5 years.

As for use, when you choose to send feedback about Claude Code with `/feedback`, Anthropic may use it to improve its products and services. Don't confuse this path with the transcript-share question that can follow the "How is Claude doing this session?" rating prompt. Transcripts shared in answer to that question are retained for up to 6 months, a much shorter period than the 5 years for `/feedback`, `/bug`, and `/share`.